**I'm new to this one. What can the DynamicWhere.ex library actually do with my data, and how are the operations driven?**

According to the description of `dynamicwhere`, the skill included in the DynamicWhere.ex plugin in the Claude marketplace, the operations are JSON-driven. That description credits the DynamicWhere.ex .NET library with dynamic filtering, sorting, paging, joins, grouping and aggregation. It says these work over `IQueryable` and EF Core, the short name for Entity Framework Core. The `dynamicwhere` skill is an API reference for the library and its Policies packages, and the plugin containing it helps Claude write correct C# and JSON for the library.